**`requiredMinimumVersion` and Claude Desktop**

`requiredMinimumVersion`, the managed setting that blocks Claude Code versions below a stated minimum, shouldn't be set on a computer that also runs Claude Desktop on the organization's provider. Claude Desktop runs its own copy of Claude Code, and that copy updates only when Claude Desktop does. For as long as the copy is older than the minimum, none of Claude Desktop's sessions start.